**Decision guide: choosing a screenshot size for Claude computer use**

The questions below apply Anthropic's advice from "Best practices for computer and browser use with Claude" (May 13, 2026).

**Are you on Claude Opus 4.7?** Begin with 1080p. Anthropic says it gives a meaningful quality lift over 720p while balancing token use against performance. Both 1080p and 1440p fit the model's 3.75 MP budget, but native 4K should still not be sent without downscaling.

**Are you on the Claude 4.6 family (Opus 4.6, Sonnet 4.6, Haiku 4.5)?** Stay below 1920x1080. That size and anything above it exceed the pixel limit and will be silently downscaled.

**Are you thinking of sending the raw capture?** Anthropic calls unscaled native-resolution screenshots the most common cause of poor click accuracy. The exception is a source image that already falls below the resolution limits.

**Are you thinking of a very small image?** Resolutions below 960x540 are on Anthropic's list to avoid, because they drop too much detail for small UI elements to be identified accurately.

**Is the capture from macOS?** Browser use screenshots there often have a device pixel ratio of 2, which can yield images at twice the resolution of the screen coordinates.

**Do you want the model to receive as much visual information as possible?** Use what Anthropic calls "max API fit", which computes a resolution per image from the native aspect ratio and spends the full pixel budget available. It is slightly more complex, and Anthropic rates its accuracy gain over a fixed 1280x720 as modest. It does prevent aspect ratio distortion, such as a 16:9 source forced into a 4:3 display resolution.